A developer running a streamable HTTP MCP server on a local machine has to choose an address to bind to, and the recommended choice is `127.0.0.1`, not `0.0.0.0`. Two other steps accompany it: every incoming connection should have its `Origin` header validated, and DNS rebinding protection should be turned on. The mcp-builder skill in Anthropic's `anthropics/skills` repository groups these three recommendations under the heading DNS Rebinding Protection in its best practices reference for MCP servers.